Luis, a QA lead, got his first batch of review drafts from Claude Cowork. The content was usable, but the drafts didn't sound like him or follow the order he normally uses. With nine of them to read, he also didn't know which parts deserved the closest check.

Two practices improve the next draft. First, he can drop an example he likes, such as a review he was pleased with, into the working folder that Cowork is pointed at. Cowork then matches its structure and voice. Second, he can ask Cowork to mark its uncertainty by adding this to the prompt:

```
flag anything you're not confident about
```

The flags tell Luis where to look first when he goes through each draft.